**Troubleshooting entry: a resuming request on the Claude API fails or behaves oddly**

Resumable Messages is a beta feature of the Claude API, enabled with the beta header `resumption-2026-10-08`. A response that leaves a turn unfinished can carry a resumption token, and a resuming request sends that token back to continue the turn. Match the symptom to one of the cases below.

*The request returns a 429 error, a 5xx error, or a stream `error` event.* Send it again with the same token. A 529 error with the code `resumption_token_check_unavailable` belongs in this group, and so does a response that never arrives. The API bills each retry that it serves, and a retry can run server tools again. Remove the new output of a failed stream from your display, because each served retry generates new output.

*The request returns a 400 `invalid_request_error` with a `resumption_` code.* Read the code in `error.details.error_code` and apply its fix. For `resumption_token_invalid`, the token is malformed or Anthropic didn't issue it, so send the token unchanged. For `resumption_request_changed`, correct the difference and send the same token. When the API can't resume a turn, it returns an error and doesn't start the turn over.

*The same output shows twice on screen.* Skip a delta marked `replayed: true` in your display if you already showed that output, and still build the block from every delta.

*The response is unexpected and none of these cases explains it.* Report it to Anthropic support by sending the request ID of that response.